The Epiq Discover tools for Claude include four that the listing classes as destructive, and each requires human approval:

```
create_project
run_document_action
create_production
delete_file
```

Two of these create something on the Epiq Discover eDiscovery platform, a project or a production, while the others run a document action or delete a file.